**Q: I assumed my server would appear in the MCP Registry under its npm name, `@my-username/mcp-weather-server`, so I was going to copy that into `mcpName`. Good plan?**

That value won't work with GitHub login. The server's name in the MCP Registry (currently in preview) comes from the `mcpName` property in the npm package's `package.json`, not from the npm `name`. With GitHub-based authentication, `mcpName` must begin with `io.github.my-username/`, where `my-username` is your GitHub username.

The two names sit side by side:

```json
{
  "name": "@my-username/mcp-weather-server",
  "mcpName": "io.github.my-username/weather"
}
```

This Model Context Protocol server is `@my-username/mcp-weather-server` on npm and `io.github.my-username/weather` in the MCP Registry.